**"Add an old CA that is still served"**

"Add an old CA that is still served" is a step before revoking a certificate authority (CA) on a Claude Enterprise MCP tunnel. The proxy can use an old CA that the fingerprint command doesn't print. Add the recorded old fingerprint to your in-use list if a replacement failed or is unfinished, or a CA was lost, and any proxy might still serve the old certificate. Do likewise if an install that ever connected prints nothing or a fingerprint missing from **Certificates**. Without a record, revoke nothing and contact your Anthropic account team. Research preview tunnels need release 3.0.0 or later.